**Planning memo: taking SDK middleware along when adding Managed Agents**

*Situation.* An application calls the Messages API on Amazon Bedrock through the Anthropic SDK. It uses middleware, the SDK hook that inspects or replaces requests and responses, to log and annotate each call. The team wants to add a feature built on Managed Agents and asks what carries over.

*The Messages API traffic can move freely.* Middleware for the Messages API is Available with all models on every one of these platforms:

- Claude API
- Claude Platform on AWS
- Claude Models on Google Cloud (Anthropic managed)
- Claude Models on Google Cloud (Google managed)
- Amazon Bedrock
- Amazon Bedrock (bedrock-runtime)
- Microsoft Foundry

*The Managed Agents traffic has fewer homes.* Middleware for Managed Agents is in beta, with all models, on the first three platforms in that list. For Amazon Bedrock, Amazon Bedrock (bedrock-runtime), the Google-managed offering and Microsoft Foundry, middleware support is listed for the Messages API only. The new feature should therefore target the Claude API, Claude Platform on AWS, or Claude Models on Google Cloud (Anthropic managed), and the plan should record the beta status.

*Coverage is narrower for agents.* With the Messages API, the application's SDK client sends each request itself, and middleware handles it. With Managed Agents, middleware runs on the calls that the SDK client makes to the Managed Agents API and on nothing deeper. The model calls that an agent makes inside its loop do not go through the middleware, so the existing logger cannot record them and the annotator cannot change them.

*Recommendation.* Reuse the middleware for client calls, and leave per-model-call logging for agents out of the middleware's requirements.